# Four Mistaken Beliefs About the Managed Agents Sandbox

Each claim below sounds reasonable for Claude Managed Agents (beta), and each is wrong. The sandbox is where an agent's `bash` and file tools run.

**"Every tool call happens inside the sandbox."** Several do not. `web_search` and `web_fetch` execute on Anthropic's servers, and custom tools execute in your own application. A custom tool is limited by your code. Its permission policy adds a limit only if that code acts on each call's outcome.

**"The web tools run elsewhere, so my environment's host list never affects them."** In a `limited` cloud environment, the environment's allowed hosts do limit `web_search` and `web_fetch`. That limit comes in addition to two others: the tool's own domain list, and the web search and web fetch settings your organization has in the Claude Console. `web_fetch` has one more restriction, because it opens only URLs that have already appeared in the session.

**"A tight host list makes the other limits unnecessary."** No limit stands in for another. Restricting the environment's hosts does not prevent the agent from using a credential on a host that you allowed, so credentials still need their own limits.

**"With every setting applied, nothing can get out."** The security settings bring risk down but leave some behind. An agent can write data it is permitted to read into its reply or into tool output. Data that must never leave the sandbox should therefore stay out of it.